**Q: I assumed the 1M context on Claude Fable 5.2 was something you opt into, with a smaller window by default. What do I have to turn on?**

Nothing, because 1M tokens is the default context window on Claude Fable 5.2. It is also the maximum, so there is no larger size to request. The context window is the amount of content the model can work with in a request.

Output has its own limit of 128k max output tokens. Claude Mythos 5.2 shares both figures. When you estimate how much text fits, note that both models use the tokenizer introduced with Claude Opus 4.7, which determines how text is counted as tokens.